Two materials scientists share an office. One pays for a personal subscription and works on a Mac; the other uses a Linux workstation under the company's organization plan. Both want to try Anthropic's new research app and wonder whether they qualify. According to Anthropic's June 30, 2026 announcement, the Claude Science beta is on macOS and Linux, so both machines are covered. The eligible plans are Pro, Max, Team, and Enterprise. The first scientist qualifies if her subscription is Pro or Max. The second has one more step: on Team and Enterprise plans, an admin has to enable Claude Science, so he needs to ask whoever administers the organization's plan to turn it on.